Two engineers at a game studio each assumed the other had fetched the secret needed to connect a newly built tunnel, and the launch checklist stalled. Their lead, Jun, wants to check whether the secret was ever displayed to anyone.

Anthropic's Compliance API logs that step. When the Cloudflare connector secret for a tunnel is revealed to the caller, the activity feed records a `tunnel_token_revealed` activity.

```
GET /v1/compliance/activities?activity_types[]=tunnel_token_revealed
```

The activity includes `tunnel_id`, which identifies the tunnel, and `tunnel_token_id`, the id of the tunnel token. Jun looks for the studio's `tunnel_id` among the results and reads the activity's `actor`. One other case matters: a token can be issued with the tunnel and returned once in the create response, and then the `tunnel_created` activity carries its `tunnel_token_id`.